Eighty-one meditations, matched with interactive artifacts that anyone can reshape by working with Claude, make up a project that Anthropic has held up as an exploration of conversation becoming a form of creative expression. An artifact is an app, tool or game created with Claude. The music producer Rick Rubin is behind the project, which is titled "The Way of Code."